`/verify/:unit/:fixture` is the deep-linkable route that Verifiable React, the todo sample in anthropics/cwc-workshops, provides for every unit × fixture pair. A unit is a registered component or feature, and a fixture is a named, reproducible render configuration. The route mounts only that unit, in a known state and with no app shell. An agent or Playwright navigates there, observes and reads the result. Appending `?chrome=0` gives a clean screenshot.